# Worked example: checking Claude Code retention across three machines

An administrator wants every machine to keep local Claude Code transcripts for the same period and sets `cleanupPeriodDays` to 14 in managed settings. The `retention_sweep` OpenTelemetry event shows whether machines run the cleanup sweep with that value.

To collect it, the administrator points `OTEL_EXPORTER_OTLP_LOGS_ENDPOINT` at an OpenTelemetry Collector that forwards to the SIEM's native ingest API. The SIEM's own OTLP receiver would also work as the endpoint. Had these sessions been exporting to the Enterprise Admin Console's collector, the administrator would have skipped that setup and forwarded events from the console's collector.

Three events arrive:

| Machine | `period_days` | `error_count` | `files_past_cutoff` |
| - | - | - | - |
| A | `"14"` | `"0"` | `"0"` |
| B | `"7"` | `"0"` | `"0"` |
| C | `"14"` | `"2"` | `"5"` |

Since `period_days` and the counters are strings, the query casts them to numbers first.

Machine A matches the managed value and reports no errors. Some local data can still be there, because the sweep doesn't cover every path and that data stays until someone deletes it.

Machine B reports 7 against a managed 14, so it isn't applying the managed `cleanupPeriodDays`. A `used_default` value of `"true"` would signal the same problem.

Machine C has the right period, but its `error_count` shows errors while listing or deleting files, so data past the retention period can remain. Its `files_past_cutoff` of 5 means either failed deletions or stale synced skills and plugins folders, and the administrator reads it together with `error_count`.